A title or role, plus an industry or a company size, is the least information needed to start prospecting in the Apollo plugin for Claude Code and Cowork. If the user's ideal customer profile (ICP) is vague, Claude is told to pose 1-2 clarifying questions first and only then move on. That instruction belongs to the ICP-parsing step of the `/apollo:prospect` skill.